**Q: Claude suggested an app in chat, tagged "No account needed." How does that work, and why two permission screens?**

The tag, also shown in the list of connectable apps, means you can create your account with the app while connecting it. This beta flow works on the web and in Claude Desktop, but not in Claude Mobile or on Enterprise plans.

1. Click "Connect" or "Connect to Claude."
2. Select "Continue with Claude," and click it again on the app's page if one opens.
3. Log in to Claude if asked, review the request, and click "Authorize."
4. Finish the app's sign-up steps.
5. Allow Claude access on the app's permission page.

The first approval identifies you to the app. The second lets Claude work inside your account there.